An oral-history archivist complains that saved Zoom interviews jump abruptly wherever no sound arrived for a moment. Her developer finds a remedy in the Zoom plugin's RTMS manual WebSocket example (anthropics/knowledge-work-plugins), which fills gaps with silence for continuous playback.

The handler remembers the last `msg.timestamp` per stream. When the gap is 500 ms or more, it writes `Math.floor(gap / 20)` silent frames, each `Buffer.alloc(640)`, which is 20 ms at 16kHz mono. A 1000 ms gap yields 50 frames. Only then does it write the base64-decoded audio.

```javascript
function handleAudioData(msg, streamId) {
  const now = msg.timestamp;
  const last = lastTimestamps.get(streamId) || now;
  const gap = now - last;

  if (gap >= 500) {
    const silentFrames = Math.floor(gap / 20);
    for (let i = 0; i < silentFrames; i++) {
      writeToFile(Buffer.alloc(640));
    }
  }

  lastTimestamps.set(streamId, now);
  writeToFile(Buffer.from(msg.content, 'base64'));
}
```